# One session of the computer-use-best-practices agent, in order

The computer-use-best-practices quickstart in Anthropic's claude-quickstarts repository is a macOS reference agent that controls the real mouse, keyboard and screen. Its README strongly discourages running it outside a virtual machine, because there are no safeguards against it uploading sensitive screenshots, deleting data or operating any application. A session unfolds as follows.

**Launch.** The agent takes its task as a string:

```bash
python -m computer_use "open TextEdit and type hello world"
```

**Startup.** An interactive session begins. The agent prints a safety banner and checks macOS permissions, and only then enters its loop.

**The response streams.** The model's output reaches the terminal live. Thinking appears in dim gray, assistant text in normal weight, and each tool call as a cyan line such as `→ computer({"action": "screenshot"})`.

**The tool runs.** The loop carries out the requested action on the real machine, whether that is taking a screenshot, moving the mouse, typing or launching an app. The result prints in yellow, for example `← computer: [image 105KB]`.

**Usage prints.** A dim line reports the turn's token counts and prompt-cache efficiency, followed by a time in seconds: `[usage] in=… cache_read=… out=… | cache_eff=…% | 12.3s`.

**The loop repeats, then pauses.** These three steps continue until the model stops calling tools. A `you >` prompt then waits for a follow-up message. Ctrl-C interrupts the current turn at any time and drops to the same prompt, and an empty line exits.

**A record remains.** Everything the agent sends or receives is also written to `runs/<timestamp>/` as a JSONL transcript together with the JPEG screenshots. The quickstart's trajectory viewer can replay the run from those files later.